At a travel-booking startup, a platform engineer runs Claude in three stages: development, where ideas are tried; staging, where releases are checked; and production, where customers use the product. Thinking at the level of the whole company account is too coarse for him, and thinking key by key is too fine. He wants something in between.

Workspaces in the Anthropic API Console, introduced on September 10, 2024, supply that layer. Anthropic says they provide an abstraction layer for a developer's overall organization and individual API keys, meaning a grouping through which both can be managed. The feature is aimed at developers who use Claude across different environments, such as development, staging and production, and across different use cases. He can create one Workspace per stage and manage each as a unit.